**Once `sshHostAllowlist` is deployed, can I tell our security team that traffic to other hosts is blocked?**

No. The `sshHostAllowlist` key in Claude Code's managed settings governs which hosts Claude Desktop connects to for SSH sessions, which run Claude Code on a remote machine. It does not govern network egress. Desktop will refuse a host that matches none of your patterns, but other routes remain; for instance, the key doesn't restrict `ssh` commands that Claude runs through the Bash tool.

If you need a hard boundary, pair the allowlist with your organization's network or zero-trust controls. This describes the key for users who sign in to Claude Desktop with a Claude account.